After an AI model answers a question about regulations, a business owner should single out no fewer than two of its claims and plan to confirm them officially, for instance on a government website, with a regulatory body or through an industry association. That minimum of two claims is the advice of Claude Academy's AI Fluency for Small Businesses course, as part of Discernment, its term for judging AI output.